A developer on an electronic health record team is building a reference screen for patients whose diabetes results from another condition. He has been copying codes by hand from old tickets and has no idea whether his list is complete.

The ICD-10 connector for Claude can list every code in a diagnosis category from the 2026 ICD-10-CM set. Diabetes due to an underlying condition is category E08. Since he works in Claude Code, he installs the plugin:

```
/plugin marketplace add anthropics/healthcare
/plugin install healthcare@healthcare
```

He restarts Claude Code, confirms with `/mcp` that the ICD10 Codes server is connected, and asks:

"What ICD-10 codes exist in the category E08 for diabetes due to underlying condition?"

The connector's `get_by_category` tool navigates diagnosis codes by a 3-character category such as E08, or by a single-letter chapter such as "E" for Endocrine diseases.